Claude's computer use tool can be affected by jailbreaks and prompt injection, like any frontier AI system. One route is instructions embedded in the webpages or images that Claude encounters while operating a desktop. Always review and verify the actions Claude takes and the logs of those actions. Tasks that require perfect precision or sensitive user information should not run without human oversight.